Tomás writes the back-office software for a furniture retailer. Orders should appear as rows, products as cards or tiles, and departments with their sub-departments as a nested list. He would like help from Claude that takes in all of these displays in DevExpress WinForms.

One skill in the Dx Winforms plugin, which DevExpress offers in the Claude marketplace, spans them: `devexpress-winforms-data-grid`. It covers the DevExpress WinForms Data Grid, meaning `GridControl` with seven views: `GridView`, `BandedGridView`, `AdvBandedGridView`, `CardView`, `LayoutView`, `TileView` and `WinExplorerView`. The same skill also covers the `TreeList`, which is for hierarchical data such as his departments. After adding Dx Winforms to Claude, Tomás has the grid views and the tree in that single skill.